`capabilities.async_tools.supported` is a value that the Models API reports for a model on the Claude API. It tells code whether that model supports async tools, the Messages API feature for answering a slow tool call right away and sending the result later. The path to read is:

```
capabilities.async_tools.supported
```

An application can read it ahead of a Messages API request, which matters because only select Claude models support the feature.